# How to remove a Slack channel from Claude Tag

Removal through the Claude Tag API, which is in beta and limited to Claude Enterprise organizations, depends mostly on whether Claude is on in the channel.

**1. Turn Claude off on the channel.** Removal usually requires this. Claude counts as on whether the channel's own setting enables it or the channel inherits that state. Make the change on the channel itself, not on its workspace.

One kind of organization is an exception. With a restricted compliance configuration, such as zero data retention, an organization can't turn Claude off through the API. Its removal request takes effect even while Claude is on.

**2. Don't treat plugins, skills, or channel managers as obstacles.** None of them prevents a removal.

**3. Send the removal request.** If it fails in one of the following ways, nothing was removed.

| Response | Cause | Next step |
| --- | --- | --- |
| `400` with `slack_channel_enabled` | Claude is still on. | Turn Claude off on the channel, then retry. |
| `400` without an `error_code` | The channel is a Slack group direct message. | Skip it. |
| `400` without an `error_code` | The channel has certain settings that an organization owner manages in claude.ai, for example a restricted runner pool. | Ask an organization owner to remove it in claude.ai. |
| `503` | The API couldn't read the settings needed to check whether Claude is on. | Repeat the request. |

The two failures without an `error_code` hold for every organization, including those with a restricted compliance configuration. They occur whether Claude is on or off, so turning Claude off doesn't resolve them.